**Covering 153.61.208.0/21 and 153.61.216.0/21 with one rule**

A firewall that allows only `160.79.104.0/21` doesn't admit Anthropic's requests from `153.61.208.0/21` or `153.61.216.0/21`, because neither falls inside that range. Both do sit within a larger block that Anthropic lists among its outbound IP addresses, meaning those it connects from to reach your systems. That block is `153.61.208.0/20`, and allowing it takes care of the two `/21` ranges at once.